An operations analyst at a logistics firm wants a small checklist to sit next to the video during morning dispatch calls. The faces should stay visible, and the tool should know which meeting it is in.

This matches what the Zoom plugin's In-Meeting Apps guide calls a sidebar app: a Zoom App shown as a panel alongside the meeting. The guide, found in Anthropic's knowledge-work-plugins repository, gives the type two key APIs, `getMeetingContext` and `shareApp`. Both appear in the guide's quick start, where they are first declared as capabilities:

```javascript
import zoomSdk from '@zoom/appssdk';

await zoomSdk.config({
  capabilities: ['shareApp', 'getMeetingContext', 'getUserContext'],
  version: '0.16'
});

const context = await zoomSdk.getMeetingContext();
console.log('Meeting ID:', context.meetingID);

await zoomSdk.shareApp();
```

Here `getMeetingContext` returns an object whose `meetingID` field identifies the dispatch call, and `shareApp` is called last, with no arguments.